A company proposing a partnership would be sorted first into General Inquiries and then into Partnership Opportunities, a label that sits beside Product Information, Order Status and others. A ticket about a faulty device would go to Technical Issues and then Hardware Troubleshooting, whose neighbors include Software Installation and Network Connectivity. The remaining branch, Billing Questions, divides into Invoice Clarification, Payment Processing and Refund Requests. Every branch has a dedicated sub-classifier in this example taxonomic hierarchy for routing tickets with Claude.